Just-in-time (JIT) provisioning, used without group mappings, creates a Claude or Claude Console account when a user assigned to the Anthropic app in the Identity Provider (IdP) first logs in. The new member gets the User role and takes one of the organization's available seats. Later changes to roles and seat types are manual. Removal needs manual attention too: someone removed from the IdP app can no longer log in, yet stays in the user list until they attempt a login or are removed by hand.